When the approval check on a pull request looks out of date, Farid pushes a throwaway commit to make it run again. His branch history is filling with these commits.

Claude Approvals, which adds the **Claude Approvals** check to GitHub pull requests, has a command for this. With write access, Farid posts a new comment with the command alone on its first line:

```
@claude approvals rerun
```

Approvals evaluates the latest commit again. Classifiers, whose answers policy rules can use, can run again, and they are billed.

A pull request from a fork needs more care. There Farid reads the change first, then adds the latest commit's full SHA and makes the command with the SHA the comment's only text:

```
@claude approvals rerun 3f9a1c07b2e84d65a0c1f7e92b4d8a6c5e0f1b23
```